An engineer opens the lifecycle diagram in his plan and finds arrows crossing and their labels piled on top of each other. He listed the states and transitions but said nothing about where each state should sit.

In the html-plan plugin, `doc-machine` draws a state machine, and rows of the form `| a | b | . |` place the states like ASCII art. Without such a grid the layout is automatic, and labels overlap once arrows cross, which is what he is seeing. The main path belongs on the top row, and the ways out go below it. For a scheduled message, the grid looks like this:

```
| scheduled | sending | sent |
| cancelled | failed | . |
```

The normal route from `scheduled` to `sent` runs across the top, while `cancelled` and `failed` sit underneath.